**Surfaces for adding MCP servers to Claude Code**

The Claude Code CLI is one place to add a Model Context Protocol (MCP) server, meaning a local program or hosted service that gives Claude Code tools beyond its built-in ones. In the CLI, the `claude mcp add` command registers the server from a terminal. The command line is not the only route, because MCP servers can also be added from other surfaces, including the desktop app, VS Code, and the web.